**Plan mode, rebuilt from sessions**

Plan mode belongs to the set of Claude Agent SDK features that your client takes over after a move to Claude Managed Agents (beta), where Anthropic runs the agent loop. Its replacement is a pair of sessions in sequence. Session one is planning-only, so its job ends with the plan. Session two then runs that plan. In Python, each session is created with `client.beta.sessions.create()`, which corresponds to `POST /v1/sessions` over HTTP.